**Q: We haven't touched `inferenceMaxTokensPerWindow`, but people are hitting the limit much earlier on long tasks. What happened?**

The counting changed, even though your number didn't. In Claude Desktop v19.9903.0 (2026-12-10), the `inferenceMaxTokensPerWindow` setting for third-party (3P) deployments began including all output of each model call while Claude is working. Calls made by subagents count too. The stated effect was the one that you're seeing: people reach the limit sooner in long tasks. If you chose your value before v19.9903.0, it was chosen under the earlier way of counting, so review whether it still suits the long tasks and subagent work that your team runs.